**Do older sessions keep the old signature algorithm?**

They don't. Consider an app built on signing in with Claude, a Beta Service, that moves from ES256 to RS256 while many people hold refresh tokens from last week's sign-ins. After the move takes effect, each of those refresh tokens yields an ID token signed with RS256. The date of the original sign-in makes no difference, because what decides the algorithm for a refresh is the app's current signing algorithm setting.